Agentic coding on Claude Opus 5.6 should get an output allowance of 128,000 tokens, which is the most the model permits. Other tasks run at `xhigh` or `max` effort can begin with 64,000. The figures are high because the model's thinking draws on the same allowance, even in cases where its content isn't returned. Streaming the response is advised at these sizes. The field that holds the number is `max_tokens`, written `MaxTokens` in the C# and Go SDKs and `maxTokens` in the Java and PHP SDKs.